A yes-or-no classifier built on the Claude API gets what it needs from the opening of each reply, so a hard cutoff on length costs it little. Short-answer and multiple-choice tasks with the answer up front are usually the best match for such a cutoff. Other responses can end mid-sentence or mid-word, and the application might have to clean them up afterward. The control that imposes this blunt ceiling, and so prevents overly long generations, is the `max_tokens` parameter.